`ce-project-tags-2026-10-09` is the beta identifier for Claude Enterprise project tags, the labels on claude.ai projects that group usage and cost in reports. It goes in the beta header of every request to the project tag endpoints of the Admin API. The SDK and the `ant` CLI send it for you. If you use either one, you need its latest version.